**From connector to operation list: the stages of a C2 build**

Step 7 of the rfq-to-quote skill, part of the Claude for Manufacturing plugin in anthropics/claude-plugins-official, models a customer's part so that the plant can estimate the time to make it. The model stays inside the plant as an estimating aid: it is not the customer's design, it is never sent, and it leaves the customer's drawing unchanged. On path C2, where the model is built from a drawing, the work runs in this order.

**Before the first call.** Claude is told to read `design-space-explore/reference/cad-adapter.md`. Fusion must be open with the document active, as there is no file-only path, and the Design workspace must be active on every call. Scripts define `run(context)` and print what they need back, inspection uses `readOnly: true`, and each call is kept under about 25 seconds.

**During modeling.** After the new document, first integrity check, stock and datums come the features, prismatic first: sketch, extrude, hole or cut, fillet, chamfer. Every feature row records its dimension, tolerance as read, `reading_basis`, view and zone.

**After modeling.** Bodies, bounding box and volume are read back and compared with a hand calculation from the drawing's dimensions, with both kept in `model_checks`. A second integrity check follows.

**Planning the work.** Setups and operations are proposed by machine class from the Plant context, covering the faces each setup reaches, the fixture note and the features each operation cuts. Outside processes are separate operations, and every assumption is attached to its operation.

**Closing items.** The estimator gets questions on every inferred datum, every assumption that changes the operation list, and every tolerance tighter than the plant has demonstrated on that process. Cost-down ideas are placed in `cost_down_proposals`, which is internal and never reaches the customer.